The new-organization rule for Enterprise Frontier Safeguards (EFS) on Claude Platform applies to a company that has two things at once: a Business Associate Agreement (BAA) with Anthropic and Legacy Zero Data Retention (ZDR). Such a company uses EFS in a new organization. It also must not confirm that its current organization is free of protected health information (PHI), whether in the Verification Portal or through its account team.